A user handing off a folder-organizing job may wonder whether Claude could permanently remove a file without checking first. In Claude Cowork, Claude always asks before a permanent deletion. Switching from the default "Ask before acting" permission mode to "Act without asking" ends the pauses before emails, messages and file sharing, but it leaves the deletion prompt in place, and there is no way to skip it.